**Q: Our firm has written these memos by hand for years, and the per-trade justification is the slow part. With the Claude for Financial Advisors template, Claude composes that justification for each trade, right?**

It isn't set up that way. The Adjustments & Rationale table in the plugin's Rebalance Rationale Memo has six columns: account, action, security, amount, what the adjustment addresses, and the advisor's rationale for why it serves the client's interest. The "What it addresses" column is taken from the draft plan. The rationale column follows a stricter rule: Anthropic's template tells Claude to enter the rationale only as the advisor stated it in the conversation. Where you have given no reason for an adjustment, the instruction is to write "— advisor to complete".